**Q: I'm having Claude clean up a pile of files through Microsoft 365, and approving each deletion is wearing me out. Can I approve once? And would that let it send email without asking?**

You can approve once for the deletions, and email stays protected. Claude for Government release 2026.12.16.1 added an **Allow for this task** option to approvals for the Microsoft 365 connector in Chat and Cowork outside Auto mode, on Claude Desktop 19.28495.0 or later. Choosing it lets Claude take the same kind of action, such as deleting files, for the rest of the task without asking again. Claude still asks each time before it sends email or Teams messages, or changes calendar events or automatic replies.